# Questions and answers: disable, disconnect, roll back, or remove a Cowork plugin

Plugins are packages that extend Claude in Cowork. Opening an installed one shows its skills, connectors, agents, and hooks, and several controls undo its effects to different degrees.

**How do I turn everything in a plugin off?**
Open the plugin and select **Disable plugin**. It applies to the whole plugin.

**What if only one external service should be cut off?**
Use the **Connectors** tab. A connector is an MCP server that gives Claude access to a service, and each one is connected or disconnected individually.

**I replaced a plugin I uploaded, and the earlier one was better. Can I go back?**
You can if your organization deploys Claude Desktop with its own model provider. In such a deployment, each time you replace or edit an uploaded plugin, the preceding version is kept, up to 20 of them. Find the one you want in the plugin's **Files** tab and select **Roll back**.

**How do I get rid of a plugin I installed?**
Go to **Customize > Plugins**, open the plugin, and select **Remove**.

**Does removal keep those saved versions?**
No. Where versions are kept, removing the plugin removes them along with it.

**Is any plugin impossible to remove?**
Yes. A plugin marked **This plugin is required by your organization** can't be removed.